So that signers can see what they are approving, a digital asset firm can have unsigned transactions decoded and simulated. Anthropic counts this among the processes distinctive to digital assets, alongside handling on-chain data the same way as any other market data. For a first deployment of Claude at such a firm, Anthropic suggests smart-contract review, exchange-versus-chain reconciliation and engineering. The guide that makes these recommendations is "The AI Investment Firm."